**Q: With the computer toolset's double-click in the Claude Messages API, am I right that leaving out the position just clicks wherever the cursor already is?**

Yes. `ComputerDoubleClickInput` double-clicks the left mouse button at the (x, y) pixel coordinate given, or at the current cursor position if `coordinate` is omitted. The `coordinate` field is optional and can be null. When it holds a position, it is an array of exactly two numbers: x pixels from the left edge, then y pixels from the top edge.

```json
{"coordinate": [640, 360]}
```

This input double-clicks 640 pixels from the left and 360 pixels from the top.